# Reports V2 (CX Analytics) in the Zoom Contact Center API

The partner-built Zoom plugin in the `anthropics/knowledge-work-plugins` repository includes an endpoint inventory for the Zoom Contact Center API, generated from the official Zoom API Hub OpenAPI document. Endpoints are grouped by tag, and each one has an operation ID that names it. The tag "Reports V2(CX Analytics)" contains 11 operations, and every one of them uses GET. They fall into three groups: eight dataset endpoints, two log endpoints and one operation logs endpoint.

**Historical datasets.** The largest group shares the prefix `/contact_center/analytics/dataset/historical/`. The final path segment names the dataset, and there are eight choices: `agent_performance`, `agent_timecard`, `disposition`, `engagement`, `expert_assist`, `flow_performance`, `outbound_dialer_performance` and `queue_performance`.

**Historical logs.** Two endpoints use `log` where the datasets use `dataset`. `GET /contact_center/analytics/log/historical/engagement` returns historical engagement log data under the operation ID `Listhistoricalengagementlogs`. `GET /contact_center/analytics/log/historical/journey` returns historical call journey data from Zoom Phone to Contact Center, and its operation ID is `ListhistoricalZoomphonetozcccalljourneydata`. Engagement therefore appears twice in the tag, once as a dataset and once as a log.

**Operation logs.** The eleventh operation, `listOperationLogs`, is called as `GET /contact_center/reports/operation_logs`. It is the single member of the tag that sits under `/contact_center/reports/`; the other ten are under `/contact_center/analytics/`.

All of these paths are relative to the base URL `https://api.zoom.us/v2`. Scope names are defined per operation and are frequently granular, so the plugin's reference advises checking the API Hub operation page for the exact scopes before implementation.